**Side by side: an article, a PDF and a ZIP file through Claude's web fetch tool**

What the web fetch tool on Claude Platform returns depends on the content behind the URL. A successful result always has the same three parts: `url`, the address that was fetched; `content`, a document block; and `retrieved_at`, the time of retrieval. The table shows where the cases diverge.

| Content | Supported type | What to expect |
|---|---|---|
| Text or HTML article | Yes | A document block with the fetched content |
| PDF | Yes | Base64-encoded data in the document's `source` |
| ZIP or another type | Not among text, HTML and PDF | Content may be returned, or an error |

**The PDF.** Its `source` looks like this:

```json
{ "type": "base64", "media_type": "application/pdf", "data": "..." }
```

If adding the file would push the request past the PDF page or size limits, the result is a `content_too_large` error. PDFs and images already in the conversation count toward those limits, so removing them can let the fetch succeed. The `max_content_tokens` parameter truncates text only and does not shrink a PDF.

**The ZIP file.** A fetch can return content that is not text, HTML or PDF. When the API estimates that it won't fit in the remaining context window, the result can also be `content_too_large`. Fetches made through dynamic filtering, where Claude runs code to filter content before it reaches the context window, skip this check.

**Unsupported types.** The code `unsupported_content_type` signals a content type that the tool does not handle. The supported set can expand without notice, so an application must not depend on this error to keep other types out.